A consultant installs a timetable-checking agent for three ferry operators, each on a different cloud, and needs a checklist of storage details to collect for uploaded schedules. All three run self-hosted Claude Managed Agents, where the Files API keeps file contents in the store that `files.store.backend` names.

| Backend | Settings that locate the store |
| --- | --- |
| `azure` | `files.store.azure.account` (the storage account) and `files.store.azure.container` (a container in it) |
| `gcs` | `files.store.gcs.bucket` |
| `s3` | `files.store.s3.bucket` and `files.store.s3.region` |

Every one of these backends needs `store.backend: postgres`. Accounts, containers, and buckets have no default. The S3 region is the exception: it defaults to the value of `AWS_REGION` and is required unless that variable is set. Credentials never go in the settings file. The server reads them from environment variables or from the identity that the cloud attaches to the host.